An HTTP 400 response to a request that deletes a Claude Tag Bundle credential can carry one of three endpoint-specific values in `error.details.error_code`: `credential_read_only`, `bundle_on_call` or `bundle_attachment_not_supported`. These are the 400-status codes listed for the Claude API's beta Delete Bundle Credential endpoint, in addition to the general HTTP errors that any method may return.